**Why does the Go SDK want two separate calls before a Managed Agents run begins? Can't one call do it?**

Claude Managed Agents splits the work into an agent and a session. Step one is `client.Beta.Agents.New`, which produces a reusable, versioned agent. Step two is `client.Beta.Sessions.New`, which starts a session that references that existing agent. Store the agent's ID and reuse it, keeping the create call in setup code rather than in the request path.

```go
agent, err := client.Beta.Agents.New(ctx, anthropic.BetaAgentNewParams{
    Name:  "Coding Assistant",
    Model: anthropic.BetaManagedAgentsModelConfigParams{ID: "claude-opus-5-6"},
})
if err != nil {
    panic(err)
}

session, err := client.Beta.Sessions.New(ctx, anthropic.BetaSessionNewParams{
    Agent:         anthropic.BetaSessionNewParamsAgentUnion{OfString: anthropic.String(agent.ID)},
    EnvironmentID: environment.ID,
})
```

Here `environment` is an environment you created earlier with `client.Beta.Environments.New`.